`docs-expert` is an agent in the Allium plugin for Claude, and it handles questions about Allium itself. The plugin's marketplace listing names the topics: what data exists, which table holds it, what a column means, which product to use, what chains are covered and how the APIs behave. The plugin queries blockchain data across 135+ chains.